A site reliability engineer spends her day in a shell and has no wish to open another desktop window to get help with her infrastructure repository. Her company has enabled Claude Code, Anthropic's AI coding agent, and she wants it where she already works.

The terminal CLI is the fit, and it offers the same agent as the Code tab in Claude Desktop. Three commands install and start it:

```
curl -fsSL https://claude.ai/install.sh | bash
cd <your-repo>
claude
```

The first line downloads and runs the installer. The second moves into the project, with `<your-repo>` replaced by the path of her repository. The third launches Claude Code there. Once it is running, she can run `/init` once so that Claude reads the project and writes a `CLAUDE.md` file, then hand it a real task. It asks before editing files or running commands.